The `version` field of `plugin.json`, a Claude Code plugin's manifest, can hold pre-release versions as well as plain MAJOR.MINOR.PATCH numbers. A pre-release adds a hyphen and a label after the number. The plugin-dev plugin's manifest reference shows three forms: `"1.0.0-alpha.1"` for an alpha release, `"1.0.0-beta.2"` for a beta release and `"1.0.0-rc.1"` for a release candidate.

```json
{
  "version": "1.0.0-beta.2"
}
```